Fergal Reid, Intercom's VP of AI, said the company's Claude-powered AI agent Fin was never meant to deflect customers. In Anthropic's Intercom case study he put it this way: "We never wanted to build a deflection engine that would just frustrate a customer and get in their way." Reid added that Intercom has always believed truly resolving customer questions is the better approach to customer support in the long run.